**Worked example: taking a new mug design to an Etsy listing**

Suppose a seller with a Printify shop wants to add a mug printed with a short quote, and has added the Print on Demand Listings for Etsy plugin from the Claude marketplace. One way to use its skills runs as follows.

**Step 1: research the theme.** While the mug is still being planned, the seller asks which search terms suit it. The find-pod-keywords skill is intended for this stage, when someone is planning a T-shirt, mug or poster design or looking for a print on demand niche. It returns Etsy keywords and tags for the theme, along with estimated searches and competition.

**Step 2: check the quote.** The seller asks whether the quote can be sold. That question is what check-design-rights is for, and it applies equally to designs and fan art. The skill looks for song lyrics, brands, characters, teams and famous people, and it is meant to be used before the item goes up on Etsy.

**Step 3: write the listing.** With the mug in Printify, the seller asks for its listing text. The write-pod-listing skill works on one product at a time and writes an Etsy title, 13 tags and a description.

**Step 4: approve.** The plugin's general pattern is that Claude reads the Printify product, researches keywords and drafts the text, and then the seller decides. Only after the seller approves the mug's text does Claude save it back to the product in Printify.